Mei leads a small open-source project and wants Claude Code to confirm that files carry the right license header. The check matters after refactors, after new components and before releases, and she is deciding whether to paste it into each skill she owns.

Pasting it in would be the embedded pattern, where a check fires automatically as part of one producing skill. That pattern suits a check that belongs to one specific workflow. Delba de Oliveira's article on Claude Code verification loops advises skipping embedded for checks that span workflows. Those checks should be standalone skills, invoked deliberately after the work exists, so they can be called from any context.

License-header verification across a repo is one of the article's own examples of a standalone check, alongside a pre-commit security scan and a pre-PR accessibility audit. The cost is that Mei has to remember to invoke it each time.